**Setup of the October 20, 2026 one-change cache test**

Anthropic's one-change cache test, measured October 20, 2026, sent a long cached conversation with a single change per request. It ran on the Claude Messages API with no tools, adaptive thinking, each model's default effort, the 5-minute cache, a cache breakpoint on the system prompt, and automatic caching. The models were Claude Fable 5.1, Claude Opus 5.5, Claude Sonnet 5.5, and Claude Haiku 5.5. Each model had two conversations of about 101,000 tokens, and both gave the same result.